# Tracing one request from prefill to printed sentence

This trace follows a Python SDK call to the Claude Messages API on Claude Opus 4.5. It uses a prefill: developer-written text in a final `assistant` message, which Claude continues.

```python
import anthropic

prefill = "The answer is ("
message = anthropic.Anthropic().messages.create(
    model="claude-opus-4-5-20251101",
    max_tokens=1,
    messages=[
        {
            "role": "user",
            "content": "What is Latin for ant? (A) Apoidea, (B) Rhopalocera, (C) Formicidae",
        },
        {"role": "assistant", "content": prefill},
    ],
)
text = next(block.text for block in message.content if block.type == "text")
print(prefill + text)
```

1. **Acceptance.** Prefills work on Claude 4.5 and earlier models that aren't retired on the platform in use, and on no other model.
2. **Generation.** The prefill stops at the open parenthesis, so the first thing Claude writes is the option's letter, with no preamble.
3. **Cutoff.** The limit of one token ends the response. `stop_reason` is `max_tokens` and `output_tokens` is 1. A longer answer would need a larger limit.
4. **Assembly.** The `text` value is `C` and nothing more, because the prefill isn't echoed. The final line prints `The answer is (C`.

The one-token limit belongs to this pattern. The prefill-free equivalent on `claude-opus-5-6` drops the `assistant` message and sets `max_tokens=1024`, since thinking tokens are counted against the limit. There, a `system` prompt takes over the formatting by telling Claude to reach its answer in its thinking and reply with the letter only, which leaves explanation out of the reply. Java and PHP call the same limit `maxTokens`, and C# and Go call it `MaxTokens`.